DOJ Main is the RSS feed at `https://www.justice.gov/news/rss`. It carries all DOJ press releases across divisions, with the Civil Division, Antitrust Division (ATR) and Civil Rights Division all feeding in, and it has to be filtered client-side by topic. A second entry, the DOJ Antitrust Division page at `https://www.justice.gov/atr/news-feeds`, lists several Atom/RSS URLs by content type for press releases, speeches and statements of interest. Both appear in the reg-feed-watcher catalog of Anthropic's regulatory-legal plugin, verified as of May 2026.